A freshly created workspace isn't yet the signal to start testing for a company that offers Enterprise Frontier Safeguards (EFS) on Claude Platform. The signal is Anthropic's approval of a first user profile. A company can reach it by running its entire application under a single user profile or by bringing its first customer through onboarding. Once the approval exists, EFS test requests can go out.